**429 errors on a regional endpoint**

A 429 error can stop Claude Code from reaching Claude on Google Cloud's Agent Platform (Google managed). On a regional endpoint, make sure that two models are supported in your region: the primary model and the small, fast model. Also consider switching to the region `global` for better availability. If you used the login wizard, running `/setup-vertex` reopens it so that the region can be changed.